An escape-room design assistant closes its connection whenever the agent goes quiet. Designers complain that it hangs up just as the agent pauses for their approval, so the rest of the puzzle never arrives.

Claude Managed Agents emits `session.status_idle` in more than one situation, and the event's `stop_reason.type` separates them. A value of `requires_action` means the turn is not finished. One example is a tool call waiting for a `user.tool_confirmation`. The client keeps reading in that case. It stops on an idle event with any other stop reason type, or on `session.status_terminated`. In TypeScript:

```ts
const stream = await client.beta.sessions.events.stream(session.id)

for await (const event of stream) {
  if (event.type === 'session.status_terminated') break
  if (event.type === 'session.status_idle' && event.stop_reason.type !== 'requires_action') break
}
```

If the stream throws or ends before either break, the client reconnects and catches up from history.